Fine-grained tool streaming (eager input streaming) gives a Claude API application access to a user-defined tool's input while the model is still writing it. A restriction goes with that early access: whatever the application shows or acts on ahead of completion should be kept to actions that can be undone. A draft preview that can be cleared meets the condition. The input is unfinished at that stage and can arrive as invalid JSON, which has to be handled before the tool runs.